A `system` list with `cache_control` on its text block is how the Anthropic Python SDK marks a shared system prompt for pre-warming, that is, loading it into the Claude prompt cache before users arrive. The call sets `max_tokens=0` and sends a placeholder user message. Afterward, `stop_reason`, `content` and `usage` on the returned object show the outcome.

```python
client = anthropic.Anthropic()

prewarm = client.messages.create(
    model="claude-opus-5-6",
    max_tokens=0,
    system=[
        {
            "type": "text",
            "text": "You are an expert software engineer...",
            "cache_control": {"type": "ephemeral"},
        }
    ],
    messages=[{"role": "user", "content": "warmup"}],
)
print(prewarm.stop_reason)  # "max_tokens"
print(prewarm.content)  # []
print(prewarm.usage)
```